**Q: Before I try it on our holdings, I'd like to know what I'll get back. What's in the report that `/analyze-bond-rv` produces?**

The final step of `/analyze-bond-rv`, a command in the LSEG Financial Analytics Plugin in anthropics/financial-services, specifies four parts:

- a bond summary table
- a spread decomposition showing the G-spread, the credit spread and the residual (G-spread minus the credit curve spread at matching maturity)
- a scenario P&L table
- a rich/cheap assessment

A fifth part is conditional. When you have supplied a benchmark bond, the command tells Claude to include a side-by-side comparison as well. The benchmark is an optional input to the command.